Reading raw JSON out of a Claude API response in the Anthropic Java SDK depends on which kind of property is wanted. For a property such as the message ID, the method with a `_` prefix hands back the raw value wrapped in a `JsonField`. For an undocumented property, the lookup is by name in a map of `String` keys to `JsonValue` values, which comes from `_additionalProperties()`.

```java
// client: AnthropicClient, params: MessageCreateParams
JsonField<String> id = client.messages().create(params)._id();

JsonValue extra = client.messages().create(params)
    ._additionalProperties()
    .get("secretProperty");
```